To authenticate Claude Code with Amazon Bedrock using an Amazon Bedrock API key, put the key in an environment variable before launching `claude`. On macOS, Linux or WSL that means an `export` line, which can go in `~/.bashrc` or `~/.zshrc` to cover every session. The variable that carries the key is named `AWS_BEARER_TOKEN_BEDROCK`.